A restricted agent in Claude Managed Agents (beta header `managed-agents-2026-04-01`) can be built by subtraction: leave the built-in toolset on and list just the exceptions. For an agent without `bash`, `web_fetch` and `web_search`, write one object per tool, each with its `name` and `"enabled": false`, such as `{ "name": "web_fetch", "enabled": false }`. These exceptions go in `configs`, while the on-by-default baseline is `"default_config": { "enabled": true }`. Both fields belong to the `agent_toolset_20260401` entry.